To let Claude run Python through the Anthropic API, a developer writes no tool implementation and only includes a predefined tool schema in the request. Whether to run code is then Claude's choice. Anything it runs executes inside an isolated Docker container cut off from the network, which rules out calls to external APIs. This server-based capability is the code execution tool.